**I'm writing a validator for MCP messages. Which top-level fields does a `subscriptions/listen` request need, and is `params` optional as it is on a generic JSON-RPC request?**

All four fields are required, `params` included. The Model Context Protocol (MCP) 2026-07-28 schema defines the request this way:

```ts
interface SubscriptionsListenRequest {
  jsonrpc: "2.0";
  id: RequestId;
  method: "subscriptions/listen";
  params: SubscriptionsListenRequestParams;
}
```

`jsonrpc` and `id` are inherited from `JSONRPCRequest`. The other two override it: `method` is narrowed from any string to the literal `"subscriptions/listen"`, and `params`, which is optional on `JSONRPCRequest`, becomes a required `SubscriptionsListenRequestParams` object. A client sends this request to open a long-lived channel for notifications.